**An export job finds no activity summaries**

If a nightly export from the Claude Enterprise Analytics API stops finding activity summaries after a move to API version `2026-10-21`, the likely cause is a renamed key. That response now places them under `data`, and `summaries` is not included. The per-user reports for usage and for cost have a similar change: each user's email, previously at `actor.email`, is now read from `actor.email_address`.